**Path looks right, JSON is valid, plugin still won't load**

*I've used the Claude Agent SDK for a while. The plugin works on my laptop, but after deploying the agent to a server it's missing from the init message's `plugins` list. The `path` names the plugin root and the manifest parses. What's left?*

Two filesystem checks remain. First, inspect the file permissions and make sure the plugin directory is readable. Second, confirm the directory really exists on that server: the SDK skips a nonexistent path, the session continues, and the plugin just never enters the `plugins` list.

For the existence check, remember that a relative path resolves against the `cwd` option and that tilde paths aren't expanded. The init message's `plugin_errors` field gives the reason for the failure.